**Q: When the PowerShell parser in Claude Code is slow and gets retried, is there a way to keep the first attempt and the retry from running at the same time?**

There is an environment variable for it, added in Claude Code 2.1.333:

```
CLAUDE_CODE_DISABLE_POWERSHELL_PARSER_OVERLAP=1
```

With the variable set to `1`, Claude Code stops a slow PowerShell parser before the retry starts, so the two don't run together. The name describes what it removes, which is the overlap between the original parser and its retry. The retry still takes place; the setting ends the slow parser first.